Priya runs customer support for a furniture retailer and has a prompt asking Claude to turn complaint emails into short ticket summaries. She keeps rewriting the instructions, adding adjectives like "brief" and "neutral", yet the summaries still come back in different shapes.

What she needs is to provide examples in the prompt, a technique known as "one-shot" or "multi-shot" prompting. It means giving Claude sample input/output pairs that guide its responses, and it is one of the most effective prompt engineering techniques. Priya pastes a sample complaint email into the prompt along with the summary she would have written for it:

```
<sample_input>
My table arrived with a cracked leg and nobody has called back.
</sample_input>
<ideal_output>
Damaged table leg on delivery; customer awaiting callback.
</ideal_output>
```

With one such pair the prompt is one-shot; with several it is multi-shot.